With payday still 10 days away, a person in Anthropic's example asks where the month's money went and gets a total of $4,309.37, with more than half going to rent and utilities and $1,024.51 to food and drink. Further questions lead Claude to check previous months, name four payments leaving checking before payday, and state the amount left. Summing spending by category across connected accounts in this way is part of Personal Finance in Claude.